An archived user profile cannot stand for the customer in a pushed authorization request (PAR) in the Claude Platform OAuth beta. The profile must be unarchived, and it must live in the organization of the app's developer. The same request asks for either `billing:attribution` or `billing:attribution offline_access` in its `scope` parameter. The parameter that carries the profile's ID is `user_profile_id`.